**How false positives are filtered from Claude's pull request findings**

False positives, meaning flagged issues that aren't real problems, get filtered out by comparing each result with how the code actually behaves. That verification comes after several agents, each assigned its own class of issue, have gone through a GitHub pull request's diff and nearby code at the same time. Parallel analysis followed by verification is the design of Code Review for Claude Code, a Team and Enterprise feature that is unavailable under zero data retention.